A design or slide deck can be missing after a move to a new device because the session in which it was made was not part of the import. In Claude Desktop on third-party (3P), the user recovers it by running the import a second time with the same zip file and covering that session when asked how far back to go. The import's final screen reports such items under **Artifacts not imported yet**.